**The QuickDesign skill's two suppression lines for Seedance R2V**

The QuickDesign skill, published in the anthropics/claude-plugins-community repository, adds two short lines to prompts for Seedance 2.0 reference-to-video (R2V):

```
No music score. No subtitles or on-screen text.
```

They are written as separate sentences, one for audio scope and one for visual scope. The first turns off the music bed that, by the skill's account, Seedance automatically layers under a voiceover. The second stops the hallucinated captions that Seedance burns into the video when a prompt contains quoted speech.